**I was told that sharing a Claude Security project is all-or-nothing. Can I give a manager visibility without handing over everything?**

It isn't all-or-nothing. Each Claude Security project can be shared with one of three roles: Full, Triage, or View. The role is chosen project by project, so View is the option to look at for your manager. A second layer of control sits with admins. Using RBAC (role-based access control), they can decide who is allowed to create projects, and who can view, triage, or manage all projects rather than only a single one. Claude Security is in beta for users on Enterprise plans.